For a clinic whose professor is to see each handoff memo before the incoming student does, the legal-clinic plugin in Anthropic's claude-for-legal repository holds every memo written by `/semester-handoff` in a queue. From there the professor approves, edits or returns it. This routing applies only if the clinic has formal review enabled; the supervision style is called the formal review queue, and the memos go to `/supervisor-review-queue`.